**Fold, as-tool or keep: four subagents compared**

In the support-desk example of Anthropic's single-agent-loop-kit repository, the plan for the "as-tool" run (audit date 2026-10-09) weighed each specialist subagent against a design with one main agent loop. Four of them show how the verdicts differ. The traffic and token numbers were produced by passing the example's `traces/traces.jsonl` through `coupling_map.py`, with `single-loop/inventory.tsv` as the record behind them.

| Subagent | Verdict | What it does | Evidence | Confidence |
| --- | --- | --- | --- | --- |
| returns | `fold` | Four-step procedure over three API calls | ~2,700 input tokens per call; 25% of traces | high |
| account | `fold` | Two sentences of prompt over three API calls | ~1,060 input tokens per call; 15% of traces | high |
| diagnostics | `as-tool` | Reads a 900-line device log, returns five sentences | ~31,200 median input tokens per call; 12% of traces | medium |
| claims | `keep` | Run by an outside insurer | Multi-turn handoff in `orchestrator.py` | high |

Returns and account are small, and the plan finds nothing in returns that needs a context of its own. Diagnostics reads far more, and the main agent has no use for the whole log, so it becomes a tool call. Its confidence is medium because only 7 of the 900 lines matter (5 ERR, 2 WARN). Were `fetch_device_logs` able to filter by level, the read would fall to a few hundred tokens, and `fold` with a better tool would be the better plan. The plan left that question to the owner.

Claims is kept because of who runs it. The insurer requires the claim record to be the customer's own conversation with its agent, so `handoff_to_claims` and `ClaimsSession` stay, and `claims.md`, Harbor Mutual's prompt, is marked as not the team's to edit.